To show what a bulk clause extraction by Luminance or Kira contributed to a deal, two counts are reported last: the findings that went into diligence issues and the consents that went onto the closing checklist. They are written as `[N] findings added to diligence issues` and `[N] consents added to closing checklist`. These are the final lines of the summary template used by `ai-tool-handoff`, a skill of the corporate-legal plugin in Anthropic's claude-for-legal repository.